While building a debugging helper for a web design studio, a developer notices that Claude navigates and clicks through client sites but never looks at console messages. Her browser executor, the code that carries out Claude's calls, already knows how to read them.

In the Claude API's browser use tool, four member tools are off by default: `javascript_exec`, `file_upload`, `read_console` and `read_network`. A member is turned on through the `configs` map in the toolset's `tools` entry:

```json
{"type": "browser_toolset_20260801", "configs": {"read_console": {"enabled": true}}}
```

Two conditions should hold before enabling one: the application's executor implements that member, and the task needs it. Both hold for `read_console` here. Her executor has no upload handling and the helper uploads nothing, so `file_upload` stays off.